Zoho People's MCP connector, listed on the Claude Marketplace, is able to change data as well as access it. The listing states: "With the required permissions, it can create, update, and manage employee and HR records." The permissions are a condition of this ability, so an AI assistant using the connector can add a new record or alter an existing one when the required permissions are in place.